A research pharmacist discovers that a participant received the wrong amount of the study drug yesterday. He has to decide how serious a category this mistake belongs in before writing it up.

Anthropic's clinical-trial-protocol skill, found in the anthropics/healthcare repository, gives a test for the deviations section it drafts. A protocol deviation, meaning a departure from the protocol or from good clinical practice, is major when it affects participant safety, rights or welfare, or when it affects data integrity or study results.

The skill names four examples: enrollment of an ineligible participant, administration of the wrong dose, failure to obtain informed consent, and failure to report a serious adverse event (SAE). The pharmacist's case matches the second example directly, so under the skill's wording he would classify it as a major deviation.